**`initial_events` at a glance**

`initial_events` sends events to a Claude Managed Agents session during the create call and starts the agent loop in that same call (beta, header `managed-agents-2026-04-01`). The array is optional and holds up to 50 events. Two types are allowed, `user.message` and `user.define_outcome`. Validation is all-or-nothing, so the list is accepted or rejected as a whole.

```json
{
  "agent": "agent_abc123",
  "environment_id": "env_abc123",
  "initial_events": [
    { "type": "user.message", "content": [{ "type": "text", "text": "Summarize the open bugs." }] }
  ]
}
```